**Who gets to hook collector-bound telemetry when sec-default is seated?**

Not anything in the user tier. Under Claude Code's sec-default mod, a `telemetry.log` record whose `to` is `collector` continues past the user tier, whoever set the collector up and whichever plugin logged it. The record reaches the exporter as the organization's tiers and the built-ins leave it. A person's hook on that stream does not run where sec-default is seated. The rule goes by tier, so the hook of an organization's plugin that was left in the `user` tier does not run either.